# Claude Code across the software development lifecycle

Claude Code is a coding agent, meaning a tool that acts on a project directly: it reads your repository, edits files, and runs commands. Before it performs a potentially destructive action, it asks for confirmation. You can reach it in three places. It is built into Claude Desktop, it runs in the terminal, and it runs in supported IDEs.

The product is designed to assist at every point in the life of a piece of software, starting with the first look at an unfamiliar codebase and continuing through shipping and maintaining production code. That work divides into five stages, each with three typical activities.

1. **Discover.** Claude Code helps you explore a codebase and its history, search documentation, and onboard and learn.
2. **Design.** The work here is planning the project, developing tech specs, and defining architecture.
3. **Build.** This stage covers implementing code, writing and executing tests, and creating commits and pull requests (PRs).
4. **Deploy.** Claude Code assists with automating CI/CD (continuous integration and delivery pipelines), configuring environments, and managing deployments.
5. **Support and scale.** The last stage includes debugging errors, carrying out large-scale refactors, and monitoring usage and performance.

The stages help when you need to place a task. A developer joining a project is in Discover, and one drafting a tech spec is in Design. Opening a PR belongs to Build, while configuring an environment belongs to Deploy. Large-scale refactoring sits in Support and scale alongside debugging and monitoring, not in Build with the initial implementation.